**Q: I'm new to this. I opened a page, asked Claude in the Chrome side panel to summarize it, and it acts like it can't see anything. What should I check?**

When Claude in Chrome can't see a webpage, go through these checks:

1. Refresh the page.
2. Confirm that the Claude in Chrome extension is enabled.
3. Check that you have granted permission for the site you're currently on.

Timing can also be the cause. Some sites rely on heavy JavaScript and need a moment to load fully, so if the page was still loading when you asked, wait until it finishes and ask again.